Aligning slide bullets, building pivot tables and formatting documents are the kinds of busywork that AI can take over, on the premise behind a San Francisco billboard along US-101 promoting a three-day work week. The advertiser's CTO, Kay Zhu, said the latest AI capability is distributed in a "super uneven" way, and that his company wants all white-collar workers to have the experience software engineers get from Claude Code, Anthropic's agentic coding tool. The billboard belonged to Genspark, according to Anthropic's customer story.